**Q: Commands vs. skills in the anthropics/financial-services plugins: what's the difference?**

They differ in where they are defined and in how they start. Slash commands are markdown files matching `commands/*.md`, and you invoke one yourself with the syntax `/plugin:command-name`. Skills are defined in `skills/*/SKILL.md` files, which hold detailed knowledge and workflows for specific tasks. According to the CLAUDE.md in Anthropic's repository, skills are invoked automatically when their trigger conditions match, so they don't depend on you typing a command. In short, a command runs when it is called by name, and a skill comes into play when its triggers match.